**`allowed-tools` and a Plugin's `reach`**

`allowed-tools` in the frontmatter of a skill, command or other Markdown file pre-approves tools, and the Plugins API accounts for it in `reach`, its classification of how far a Plugin version reaches. A version that is not `remote` becomes `privileged` when such a file has `allowed-tools` with any value, with two exceptions: an empty value, or one naming only `AskUserQuestion`, `TodoWrite` and `ToolSearch`. Claude Enterprise organizations are the only ones with this API; Claude Console and HIPAA-readiness organizations lack it.